**Decision guide: hand-off in the subpoena-triage skill**

Step 9 of the subpoena-triage skill, part of the litigation-legal plugin in Anthropic's claude-for-legal repository, tells Claude how to route a subpoena after triage.

**Is the next step a substantive response?** Serving objections, producing documents, appearing for deposition and filing a motion to quash all count. Before any of them, the skill has Claude read `## Who's using this` in `~/.claude/plugins/config/claude-for-legal/litigation-legal/CLAUDE.md`. Triage, scoping and internal calendaring need no such gate.

**Is the role Non-lawyer?** If so, Claude is to ask whether an attorney has reviewed the matter and must not continue without an explicit yes. The warning names three risks: a missed deadline risks contempt, over-producing waives privilege, and under-producing risks sanctions.

**Has no attorney reviewed it?** Claude is instructed to generate a one-page brief to take to one. It covers the subpoena type, issuing authority, deadlines, scope sought, objections and their strength, privilege and burden issues, proposed response posture, what could go wrong and what to ask. For finding a lawyer, the skill calls a professional regulator's referral service the fastest starting point: the state bar in the US, the SRA or Bar Standards Board in England & Wales, the Law Society in Scotland, Northern Ireland, Ireland, Canada or Australia, or the local equivalent.

**What is the classification?**

- Grand jury subpoena: stop, flag for escalation, and skip standard triage.
- Civil investigative demand (CID) from a regulator: flag that regulator-specific norms apply and recommend outside regulatory counsel.
- Anything else: offer to create a matter, usually yes, because subpoenas are almost always material enough to track.

**Is a legal hold issued with the subpoena's scope?** If not, hand off to `/legal-hold --issue` immediately.